# Design note: the cookbook's CSV export of Claude API usage

**Purpose.** The Python function `export_usage_to_csv` in the Claude Cookbook writes an organization's usage to a CSV file for external analysis. It reads from `usage_report/messages`, the Messages Usage endpoint of Anthropic's Admin API, with an Admin API key. By default it covers 30 days and writes `usage_data.csv`.

**Grain of a row.** The query asks for daily time buckets and groups by three dimensions at once through the array parameter `group_by[]`:

```python
from datetime import datetime, time, timedelta

end_time = datetime.combine(datetime.utcnow(), time.min)
start_time = end_time - timedelta(days=30)
params = {
    "starting_at": start_time.strftime("%Y-%m-%dT%H:%M:%SZ"),
    "ending_at": end_time.strftime("%Y-%m-%dT%H:%M:%SZ"),
    "group_by[]": ["model", "service_tier", "workspace_id"],
    "bucket_width": "1d",
}
```

With this grouping, each result in a bucket carries `model`, `service_tier` and `workspace_id`, and the function turns every result into one row.

**Columns.** A row holds `date`, `model`, `service_tier`, `workspace_id`, `uncached_input_tokens`, `output_tokens`, `cache_creation_tokens`, `cache_read_tokens` and `web_search_requests`. The last column comes from a nested value, read as `result.get("server_tool_use", {}).get("web_search_requests", 0)`.

**Paging bound.** The function loops while `page_count < max_pages`, copies the base parameters on each pass, and adds `page` whenever the previous response supplied `next_page`. It leaves the loop when `has_more` is false or `next_page` is missing. The export sets `max_pages` to 20, twice the default of 10 in the cookbook's general paging helper `fetch_all_usage_data`. The cap bounds the loop, so pages beyond the twentieth are never requested and their rows do not reach the file.